The public surface of Claude for Foundation Models, a beta Swift package, consists of its Foundation Models provider conformance and the types that configure or report on that provider. Examples include `ClaudeLanguageModel`, `ClaudeModel`, `AuthMode`, `ClaudeServerTool` and `ClaudeServerToolActivity`. It does not serve as a general-purpose client for Claude's Messages API. Developers who want to call the Messages API directly from another language should turn to the Client SDKs.